**Q: What can I actually do to people in my org through the Claude platform's beta Users API? Just looking for the overview.**

The beta organization Users API on the Claude platform has five endpoints, and all of them live under `/v1/organizations/users`:

```
GET    /v1/organizations/users                      List Users
GET    /v1/organizations/users/{user_id}            Get User
POST   /v1/organizations/users/{user_id}            Update User
DELETE /v1/organizations/users/{user_id}            Remove User
POST   /v1/organizations/users/{user_id}/sign_out   Sign Out User
```

With these you can list the organization's members, fetch one member by user ID, change a member's organization role, remove a member from the organization, or sign a member out of Claude everywhere while keeping their membership. Four of the five take a `user_id` in the path, and only List Users works on the collection as a whole.